Claude Mythos 5.2 (`claude-mythos-5-2`) supports fast mode in Messages API requests, as Claude Fable 5.2 does. The model has the same capabilities as Claude Fable 5.2 and is available to organizations verified through Anthropic's verification programs, such as the Cyber Verification Program. Check which platforms offer fast mode for Claude Mythos 5.2 specifically before depending on it, because its platform availability is listed separately from the platform list given for Claude Fable 5.2.